Roughly half the output tokens of max effort bought nearly the top success rate when effort, the setting for thinking depth, was set to high, while max itself scored best at a higher token count. These findings come from Anthropic's end-to-end UI automation tests across desktop applications, browsers, and multi-application workflows, reported May 13, 2026. Against Claude Opus 4.6, the tested model raised its OSWorld score at low, medium and high effort with about the same token use. All of these figures describe Claude Opus 4.7.